**Four routes to written research in Earnings Reviewer, compared**

The Claude marketplace plugin Earnings Reviewer describes its workflow as "Earnings call and filings to model update to note draft." Four of its parts produce written research, and they differ in timing, output and scope.

| Part | Timing or setting | What it produces |
|---|---|---|
| earnings-preview | Before a company reports quarterly earnings | Pre-earnings analysis, positioning notes, bull/bear scenarios |
| earnings-analysis | Quarterly results of companies already under coverage | Earnings update report of 8-12 pages |
| morning-note | The 7am morning meeting | Concise morning meeting note |
| earnings-reviewer | When a covered name reports | Updated coverage model and a draft post-earnings note |

The earnings-preview skill looks ahead. Its analysis is built from estimate models, scenario frameworks and key metrics to watch, and its bull/bear scenarios lay out optimistic and pessimistic cases.

Length separates earnings-analysis from morning-note. The first creates professional equity research reports of 3,000-5,000 words in a fast-turnaround format, and it applies to companies already under coverage, meaning ones the analyst follows. The second summarizes overnight developments, trade ideas and key events for coverage stocks in a style the listing calls tight, opinionated and actionable.

The earnings-reviewer component differs in scope, because it handles an earnings event end to end. It reads the call transcript and filings, updates the coverage model, which is the financial model kept for the company, and then drafts the note.